`__dirname` has no value in ES modules (ESM), and the same is true of `__filename`. For that reason an ESM `.ts` file that reads local files for the Claude API should never contain `path.join(__dirname, ...)`. The failure arrives at runtime, as `ReferenceError: __dirname is not defined`. A script-relative directory can be derived from `import.meta.url` instead.

```typescript
// Never in ESM: path.join(__dirname, ...)
const here = path.dirname(fileURLToPath(import.meta.url));
```